A Compliance Access Key created in claude.ai after June 2026 has a narrow delete reach in the Claude Compliance API: it deletes projects in the new projects experience only in the organization it was created in. Keys created at admin.claude.com reach further, as do most older keys that work across all organizations. Those can delete such projects in any organization under the parent organization.